**Q: We run contract reviews through the Claude API, and Claude Opus 5.6 sometimes drops points I'd want listed. How do I get the complete version?**

Claude Opus 5.6 writes more concisely than Claude Opus 5.5, and in rare cases it is too terse for detailed work such as legal review. When you need more detail, add this to your system prompt:

```text
Do not set yourself a word, page or item target. Keep each point tight, but never shorten the work by leaving points out: the reader uses it as the full record and will not re-read the sources, so anything omitted is lost to them. Keep any summary short and let the body run as long as the material needs.
```

Expect longer and costlier responses, so reserve the text for work that needs it.